**Q: New to our company's Claude Team account. When should I open Claude, and when should I use Claude Code?**

Choose by the kind of work. Claude, which you reach on the web, desktop and mobile apps, suits writing, research, analysis and collaboration across teams. Claude Code is a command line tool, and it suits coding workflows and development tasks that happen in the terminal. For example, drafting a project proposal or analyzing research findings belongs in the Claude apps, while delegating a complex coding task belongs in Claude Code. You don't have to pick one product for good, because a Team subscription covers both. The same holds on Enterprise plans, provided that the seat includes Claude Code.